**The `usage` field and Claude API prompt caching**

The `usage` field of a Claude API response shows whether prompt caching is working. Three counts matter:

- `cache_creation_input_tokens`: tokens written to the cache.
- `cache_read_input_tokens`: tokens read from the cache.
- `input_tokens`: only the tokens after the `cache_control` marker, the field that ends the cached text.

Working caching produces a write on the first request and reads on later ones. For example, the first question shows 3,010 written and 0 read, and the second shows 0 written and 3,010 read. In the Python SDK:

```python
print(response.usage)
```